`org_user_viewed` and `org_users_listed` are Claude Compliance API activity types that record reads of organization members. `org_user_viewed`, an `OrgUserViewed` object, records that an organization user was viewed and gives that user's tagged ID in `user_id`. `org_users_listed`, an `OrgUsersListed` object, records that organization users were listed and defines no `user_id` field. GET `/v1/compliance/activities` returns both, each with an `actor`.